**Q: Just curious, where did the idea for the Replay Theater mod come from, and how much prompting did it take?**

Replay Theater started as one of ten ideas that Claude wrote for Claude Code mods. Its pitch was "Scrub through what Claude just did." The idea described a timeline of every edit, drawn with `ui.render` on `Pane` with `Button` elements and recorded from `tool.call`, so that a developer could review a long run in a minute. It called the mod a bigger project because the timeline needs its own state.

One short build prompt then picked this idea and two others by number:

> implement 1,2,7. give me zips for them. test them in claude code and get me screenshots of what they look like when used.